Before letting Claude's own code loop over your tools inside a sandboxed container, check which data arrangements the workload is bound by. If the answer includes HIPAA coverage or zero data retention, this approach is ruled out, because it carries a "Not eligible" status under each of them. The approach in question is programmatic tool calling, a Messages API feature of Claude Platform that runs on the code execution tool. Treat neither arrangement as extending to it.